ID only, or ID plus version: these are two ways a PHP program can point a Claude Managed Agents session at an existing agent. Both go into the `agent` argument of `$client->beta->sessions->create`. For the first, pass the ID returned when the agent was created. For the second, build the typed object with `BetaManagedAgentsAgentParams::with()`, giving it the agent's `id` and `version` (written without `type:`, this requires PHP SDK 1.0.0+).

```php
// ID only
$agentRef = $agent->id;

// ID and version
$agentRef = BetaManagedAgentsAgentParams::with(id: $agent->id, version: $agent->version);

$session = $client->beta->sessions->create(
    agent: $agentRef,
    environmentID: $environment->id,
    asyncTools: ['type' => 'enabled'],
    title: 'Nightly check',
);
```